A graduate student named Tomás keeps his lab's data-processing scripts in one repository and opened Claude Code there for the first time this morning. He wonders what he should set up before doing anything else.

His situation is one of the triggers listed for `claude-automation-recommender`, the skill in the claude-code-setup plugin of Anthropic's anthropics/claude-plugins-official repository. The skill's description says to use it when a user asks for automation recommendations, wants to optimize their Claude Code setup, mentions improving Claude Code workflows, asks how to first set up Claude Code for a project, or wants to know what Claude Code features they should use. First-time setup is on that list, so Tomás can write "help me set up Claude Code", one of the plugin README's example prompts. A colleague who has used Claude Code for months and wants smoother workflows fits the same skill.